A train timetable parser sends its hardest scans to Claude Opus 5 at effort `max`. To speed things up, the developer adds this setting, and every one of those requests starts failing with a 400 error:

```text
thinking: {"type": "disabled"}
```

The combination is not allowed. On Claude Opus 5, thinking (the model's internal reasoning) is on by default, and it can be disabled only when effort, the parameter that controls how much the model thinks, is `high` or below. Pairing the disabled setting with `xhigh` or `max` returns a 400 error.

There are two valid paths. The developer can remove the disabled setting and keep `max`, or keep thinking off and drop effort to `high` or lower. With thinking off, Claude Opus 5 can occasionally write tool calls as text or leak internal XML tags.